**I have my `uprof_` IDs. Can I start sending them from Vertex AI right away?**

*I assumed an ID from my Claude API organization would work anywhere once created.*

One step comes first: linking. A user profile ID identifies an end customer, and before you send one from a cloud platform you link your account on that platform to the organization where the profiles were created. What you link depends on the platform:

- Amazon Bedrock: your AWS account
- Vertex AI: your Google Cloud project
- Microsoft Foundry: the organization that holds your Foundry resource (only deployments hosted on Anthropic)

In your case, link the Google Cloud project and then begin sending IDs. Don't use a successful Vertex AI response to judge whether the ID is right, because it doesn't confirm a match. The steps are at `https://platform.claude.com/docs/en/manage-claude/user-profiles/platforms.md`.